**I just got my Elfcare results back, and a friend mentioned there's a plugin that lets Claude look at them. I figured it only handles biomarker numbers, so my scans and the doctor's write-up wouldn't be included. Is that right?**

No, the coverage is wider than that. The Elfcare plugin in the Claude marketplace works with your published health results, and its listing names five kinds of content among them: your doctor summary, biomarkers, imaging results, body composition data, and trends over time. Both the imaging results and the doctor summary are therefore things you can ask Claude about.

The results in question are the published ones. To reach them, you connect your Elfcare account. Access is read-only and requires your consent.